Yusuf, a technical writer, had an agent draft several files on Monday and cannot find them on Tuesday, after the sandbox had stopped. His team runs managed-agent sessions with the Vercel self-hosted sandbox quickstart in `anthropics/claude-quickstarts`, and he asks where the files were written and why they vanished.

When a sandbox starts, the quickstart's webhook function creates two directories, `/mnt/session` and `/workspace`, and it uses `/workspace` as the workdir, the directory the agent's tools work in, like the other self-hosted sandbox variants. Both are plain directories and not persistent volumes. Vercel Sandbox has no volume API, according to the quickstart, so the working tree is gone when the sandbox stops. Yusuf's drafts existed only for the lifetime of that sandbox.